A pair-programming assistant needs to shrink its long histories, but its developer has three worries. Summarizing might interrupt a debugging run, the user might be left waiting, and the exact code from the last few exchanges might get paraphrased away.

On-demand compaction in the Messages API addresses each one. The feature is in beta on the Claude API with the `compact-2026-09-04` header. Sending the top-level `compaction` parameter returns a signed `compaction` block, which summarizes the messages sent and goes first on later requests in their place.

Timing is up to the developer, who chooses when to compact, such as after a task finishes. The compaction request can run in the background. Recent turns can be kept word for word after the summary, so the latest diffs stay exact. On models with preserved thinking, the thinking in those kept turns can also stay valid.